# Troubleshooting: `!fast` didn't speed up Claude Tag

`@Claude !fast` asks Claude Tag, Claude in Slack, to put a session into fast mode, which runs on Opus models and trades a higher per-token cost for faster output. When nothing changes, match Claude's reply below.

**`Fast mode isn't turned on for this organization. An organization owner can turn it on.`** An Owner has to allow fast mode first.

**`Fast mode can't be changed for organizations with restricted compliance settings.`** The organization's compliance settings rule fast mode out. Continue at standard speed.

**`Fast mode isn't available for this session.`** Try again in a new thread. An identical reply there means the channel doesn't have fast mode available.

**`Only a workspace member who can use Claude here can change fast mode.`** Have a full workspace member who can message Claude in this channel send the command.

**`No session is running in this channel.`** You sent it at the top level of a channel lacking its own session. Run `!fast` in a thread.

**`No session is running here, so there is nothing to switch.`** You sent `!fast off` in a thread where Claude has no session. If fast mode was enabled at the channel's top level, send `@Claude !fast off` at the top level too. If not, no action is needed, since a new session in that thread begins at standard speed.

**`Sorry, I couldn't change fast mode. Please try again.`** Resend the command.

**`Fast mode is on for this thread.` and nothing more, on a non-Opus session such as Sonnet.** This looks like success, but the model switch didn't happen. The session holds its model and replies at standard speed. One possible cause is having no Opus model among those you can use.